**Missing checkpoints or Code conversations despite long retention**

Older checkpoints and large tool outputs can vanish from a user's Code sessions in Claude Desktop on third-party (3P) although an administrator set the app's session retention keys to keep those sessions. The cause is the cleanup that Claude Code performs itself. Conversations of Code sessions can be lost as well once a Claude Code setting gives them an age limit. One such setting is `cleanupPeriodDays` in Claude Code managed settings, a number of days beyond which conversations are deleted. Another is `desktopSessionCleanupPeriodDays`, which can appear in either user or managed settings.